Moving a Zoom recording to the trash and deleting it permanently are reported as separate webhook events. The partner-built Zoom plugin for Claude, in the anthropics/knowledge-work-plugins repository, draws this line in its webhooks reference. The description "Recording moved to trash" belongs to `recording.trashed`, while "Recording permanently deleted" belongs to `recording.deleted`.